The Oneteam connector supports reports and analytics for an organisation on Oneteam's Employee Experience Platform. Using it, Claude can query engagement metrics and user counts over time, statistics for each community, performance reviews and survey results. Communities are one of the structural units of a Oneteam organisation, along with teams and function groups. The connector's tools include `get_analytics`, `get_performance_report` and `get_survey_report`.